**Worked example: a new engineer gets access to Claude on Google Cloud**

Dana joins a company that uses Claude Models on Google Cloud (Google managed), the service in which Google operates Claude inside Agent Platform. An admin prepared the project, `acme-dev`, before she arrived.

She begins with the prerequisites. The project has billing on and she knows its ID. She installs the gcloud CLI, which is Google Cloud's command-line tool, signs it in, and installs Claude Code. Then she points gcloud at the project:

```bash
gcloud config set project acme-dev
```

Although the project is ready, her own account can't call Claude yet. Whichever identity makes the calls must have an Identity and Access Management (IAM) role that includes `aiplatform.endpoints.predict`. The Agent Platform User role, `roles/aiplatform.user`, includes it. The command that grants the role has this general form:

```bash
gcloud projects add-iam-policy-binding PROJECT_ID --member=PRINCIPAL --role=roles/aiplatform.user
```

For a person, `PRINCIPAL` is `user:` and then an email address. Dana isn't allowed to change the project's IAM policy, so she asks the admin to run the filled-in version:

```bash
gcloud projects add-iam-policy-binding acme-dev --member=user:dana@example.com --role=roles/aiplatform.user
```

With the role granted, she signs in with Application Default Credentials, the Google Cloud credentials that Claude Code uses:

```bash
gcloud auth application-default login
```

Last, she connects Claude Code. It asks for a project ID and a region, and she supplies `acme-dev` and `global`. Claude Desktop asks for those same two values.